The `table` and `data_table` blocks in the `lesson.json` content file of the `k12-lesson-plan-creation` skill (anthropics/k12-teacher-skills) are used according to whether they have `headers`. A `table` with no `headers` holds term/definition pairs or label/value reference rows. A `table` or `data_table` with `headers` holds real tabular data with column labels, such as misconceptions, scaffolds or the data set students analyze. Setting `display: "large"` renders cells in big centered type, giving a word grid young students point to and read.

```
{type: table|data_table, headers[]?, rows[[]]}
```